**Reference map: which side runs each tool in Claude Managed Agents**

Every Claude Managed Agents (beta) agent works in a sandbox, an isolated workspace such as a container for running commands and handling files. The environment determines where that sandbox is: Anthropic-managed (a cloud environment) or on your infrastructure (a self-hosted sandbox, driven by a program you run called a worker). The choice moves some tools and leaves others where they are.

| Tool or connection | Cloud environment | Self-hosted sandbox |
| --- | --- | --- |
| Bash and file tools | Anthropic-managed sandbox | Your worker, inside your network |
| Web search | Anthropic's side, outside the sandbox | Anthropic's side, outside the sandbox |
| Web fetch | Anthropic's side, outside the sandbox | Anthropic's side, outside the sandbox |
| Connection to MCP servers | Made by Anthropic | Made by Anthropic, not the worker |

Custom tools that a worker serves also run inside your network.

**Reading the map.** Suppose an agent needs two internal systems with no public route: a staging database reached from the command line, and a ticket system behind a private MCP server.

The database is a case for a self-hosted sandbox, because bash commands execute on a worker within your network. Those hosts are also yours to configure, log, and audit, so the same option suits an agent that has to run under your organization's own compliance and audit controls.

The ticket system needs a different answer. Placing a worker beside the MCP server doesn't help, since Anthropic opens that connection. An MCP tunnel can reach the private server, and it works with either type of environment. MCP tunnels are a research preview that requires an access request, and only the Claude API offers them.